You may look for **Permission mode** before asking Claude to edit your Google Calendar and find it missing. That's expected if the message box offers **Chat** and **Cowork** and you began the conversation in **Chat**. There, what Claude may do without asking comes from the per-tool settings (**Needs approval**, **Always allow**, or **Blocked**) called **Tool permissions**, which belong to the Google Calendar connector.